The commercial-legal cold-start interview, in Anthropic's claude-for-legal repository, runs Part 2 (the playbook) once per pass. A user who picked both sales-side and purchasing-side gets the sales-side run first, written to `### Sales-side playbook`, and builds purchasing-side afterward with:

```
/commercial-legal:cold-start-interview --side purchasing
```

For a user who picked one side, the answers go to the matching subsection, and the other subsection keeps its placeholder pointer.